The Intake part of a guide written by `/legal-clinic:build-guide`, the supervisor's skill in the legal-clinic plugin of Anthropic's claude-for-legal repository, holds four lists. The questions supplement or replace the plugin's generic intake defaults. Red flags are items to surface in the intake summary when they are present. Good-fit criteria describe the cases the clinic takes, and refer-out criteria describe those it does not.

```markdown
**Questions to ask** (supplement/replace the generic defaults):
**Red flags** (surface these in the intake summary if present):
**Good-fit criteria** (cases this clinic takes):
**Refer-out criteria** (cases this clinic does not take):
```